The `oss-review` skill, part of the ip-legal plugin in Anthropic's claude-for-legal repository, has a precondition: Claude reads the team's practice profile before it scans any dependencies.

```
~/.claude/plugins/config/claude-for-legal/ip-legal/CLAUDE.md
```

If that file is missing or still contains placeholders, Claude stops and runs `/ip-legal:cold-start-interview`. The profile supplies who owns open source (OSS) review on the team, often engineering with legal sign-off, the escalation routing for copyleft obligations, and the work-product header to prepend. When the profile has an OSS policy uploaded, Claude reads it too and treats it as the source of truth for accepted, review-triggering and banned licenses.